A custom agent loop that needs fine-grained control over Claude can run against any of several platforms. The direct route is the Claude API. The alternatives are Microsoft Foundry, Claude Models on Google Cloud in its Anthropic managed or Google managed form, Claude Platform on AWS, Amazon Bedrock and Amazon Bedrock (bedrock-runtime). All models are marked as available on every one of these. The interface that they share for this kind of work is the Messages API.